**Four mistaken assumptions about networking with Claude**

*"A request from `160.79.104.0/21` must have come from our account."* It did not necessarily. That range and `153.61.208.0/20` are Anthropic's outbound addresses, the ones it connects from when it calls your systems, and all Anthropic customers share them. The source address shows that Anthropic carried the request, while the customer behind it stays unidentified. Pair the allowlist with another form of access control.

*"Claude's hosted browser has a permanent address list that I can copy once."* The browser's addresses can change over time. They are published under the `Claude-Agent` entry at claude.com/.well-known/sail, so a copy made once can fall out of date.

*"Allowing Anthropic's inbound addresses is enough for claude.ai to work on a locked-down network."* The inbound addresses are the ones your network connects to, and they don't cover every host from which claude.ai and Claude Console load resources. Sign-in is the concrete example: it pulls a browser check from hCaptcha, and blocking that check can make sign-in fail. Add these two names to the allowed hosts:

```text
hcaptcha.com
*.hcaptcha.com
```

*"An Anthropic-managed offering on Google Cloud sends my requests straight to Anthropic's addresses."* With Claude Models on Google Cloud (Anthropic managed), the request travels first to `claude.googleapis.com`. That host is Google Cloud's gateway, and it forwards the request to Anthropic. Anthropic's inbound IP addresses don't apply to those API requests, so an egress rule that lists only those addresses misses the real destination.